Verification status is the first thing to check when someone wants a Claude API app to run on "mythos" or "mythos 5.2." Without it, the app should call `claude-fable-5-2` (Claude Fable 5.2). With it, the request resolves to the model the person named: Claude Mythos 5.2, whose ID is `claude-mythos-5-2` and whose use is limited to verified organizations.